A gap of up to one day can open between attaching your own encryption key to an active workspace and that key taking effect, and data written inside the gap remains under Anthropic's key. An unused workspace has no such gap: attach the key before its first request, and that request is when the key starts working. Both behaviors apply on Claude Platform and Claude Platform on AWS, and they explain why Anthropic recommends a fresh workspace for customer-managed encryption keys (CMEK).